**Q: I assumed that a memory plugin like Dazzer has to run scripts on my machine to capture what I'm doing. Is that how it works?**

No. According to its listing in the Claude plugin marketplace, the Dazzer plugin "runs no hooks or scripts on your computer." What the listing describes instead is a connection and a set of skills. The connection links your AI to Dazzer at graph.dazzer.io, and you sign in with your Dazzer account. The skills hold Dazzer's rules for using the memory, which you and your team's AI tools read from and save to. One of them, capturing-what-settles, sets out when work is captured: at each boundary where a decision, fact or correction settles, or a task finishes.